A property management company has an agent that writes an inspection report to disk after each site visit. Since the team moved to Claude Opus 5, a visit with three findings yields a long Markdown file with an overview, a recap and a second recap. Their prompt line about brief chat replies did not address it.

File length is a separate matter from conversational verbosity. Reports, Markdown documents and summaries that Claude Opus 5 writes to disk are often longer than those from prior models. A product that includes Claude-authored documents should therefore calibrate their length with an explicit instruction of its own:

```text
Match the length of written documents to what the task needs: cover the substance, but do not pad with filler sections, redundant summaries, or boilerplate.
```

The wording ties length to the task, keeping the substance of the inspection while ruling out padding.